**Q: Found a bug in the single agent loop kit. I gather nobody is watching the issue tracker and I should fork it instead. Is that right, and does the license allow it?**

That's right. The single agent loop kit (GitHub repository anthropics/single-agent-loop-kit) is provided AS IS, and its issues and pull requests are not monitored, so bug fixes and the implementation of feature requests are not guaranteed. The README labels it a reference implementation that is not maintained and not accepting contributions. It is licensed under Apache-2.0, with the terms in the `LICENSE` file, and the README invites you to fork it and adapt it to your own system.